Shared request-building code sometimes attaches sampling settings to every call regardless of model. For Claude Fable 5.2 and Claude Mythos 5.2, that habit is risky, since some values are answered with a 400 error. The recommended practice, identical to the one for Claude Fable 5.1, is to send none of them. When reviewing code that targets `claude-fable-5-2` or `claude-mythos-5-2`, the three names to find and delete are `temperature`, `top_p`, and `top_k`.